Minutes after submitting a large group of translation requests to Claude, a localization manager named Henrik spots a mistake in his instructions. He wants to call the job off and wonders whether it halts at once.

His group is a Message Batch, a batch of Message creation requests on the Claude API. Batches may be canceled any time before processing ends, using this endpoint:

```
POST /v1/messages/batches/{message_batch_id}/cancel
```

Cancellation is not necessarily immediate. Once it is initiated, the batch enters a `canceling` state. During that state the system may complete any in-progress, non-interruptible requests before finalizing the cancellation. Henrik should therefore expect that some translations already under way may still finish with the faulty instructions. He also needs to send the request before processing ends, since that is the window in which a batch may be canceled.